Sometimes a hook script in Claude Code checks a pending tool call, finds nothing wrong, and should leave the decision to the usual permission handling. The script can stay silent without approving the call, and the normal permission flow then applies to it. For a `PreToolUse` hook, which runs before the tool executes, this "no objection" result is reported with exit code 0.